**A hook that matches only `MultiEdit`**

*Q: I set up a Claude Code hook a long time ago with `MultiEdit` as its matcher. `MultiEdit` is still one of the editing tools, right? Why is `/status` complaining about my hook?*

A: No, the `MultiEdit` tool has been removed from Claude Code. A hook's matcher names the tools that the hook applies to, so a matcher naming only `MultiEdit` points at a tool that no longer exists. Claude Code 2.1.359 (January 5, 2027) added a `/status` warning for exactly this case: hooks whose matcher names nothing but the removed `MultiEdit` tool. To find hooks in that state, run `/status` in a session on that version and read the warnings.